# Line-by-line walkthrough: a parcel-pricing tool for Claude in Ruby

A tool is application code that Claude can ask to have run. In the Anthropic Ruby SDK, one class describes the tool's input and a second class does the work. This program offers `claude-opus-5-6` a postage calculator.

```ruby
anthropic = Anthropic::Client.new

class ParcelInput < Anthropic::BaseModel
  required :weight_kg, Float
  required :speed, Anthropic::InputSchema::EnumOf[:standard, :express]
end

class ParcelPrice < Anthropic::BaseTool
  input_schema ParcelInput

  def call(parcel)
    case parcel.speed
    when :standard then parcel.weight_kg * 2.0
    when :express then parcel.weight_kg * 5.0
    else raise ArgumentError, "Unsupported speed: #{parcel.speed}"
    end
  end
end

anthropic.beta.messages.tool_runner(
  model: Anthropic::Model::CLAUDE_OPUS_5_6,
  max_tokens: 1024,
  messages: [{role: "user", content: "What does a 3 kg express parcel cost?"}],
  tools: [ParcelPrice.new]
).each_message { |message| puts message.content }
```

**The client.** No `api_key` argument appears, because the SDK reads `ENV["ANTHROPIC_API_KEY"]` by default.

**`ParcelInput`.** It inherits from `Anthropic::BaseModel`. Every `required` line pairs a field name with a type. `weight_kg` is a `Float`, and `speed` uses `Anthropic::InputSchema::EnumOf` to list its permitted values.

**`ParcelPrice`.** It inherits from `Anthropic::BaseTool`, and `input_schema` ties it to the input class. The argument of `call` exposes each declared field as a method, such as `parcel.weight_kg`. Enumerated values are compared as symbols, which is why the branches read `when :standard` and `when :express`.

**The runner.** `tool_runner` sits in the beta namespace, under `anthropic.beta.messages`. It receives an instance of the tool in `tools` and handles the tool execution loop, so the program has no loop of its own. The chained `each_message` block sees each message and prints its content.